**Q: I'm a keyboard person. I hit Return on Claude Desktop's renamed-folder prompt and nothing happened. Is it frozen?**

It isn't frozen. The prompt that Claude Desktop shows on macOS 14 or later, asking whether to keep a renamed or moved folder connected, is answered by clicking a button, and Return has no effect. Escape does work, but it counts as **Not now**, so the session won't use the folder until you connect it again. To accept, click **Keep connected**.

Don't leave the prompt waiting too long. After 10 minutes with no answer it closes, and the session stays without the folder.